For preserved thinking purposes, moving to a different account or cloud platform is handled the way a model switch is. The feature decides which thinking blocks from earlier turns a supported Claude model can use, and your part is to go on sending the complete history. A caveat applies to two products: in Claude Code and the Claude Agent SDK, a conversation that comes from another organization can be met with a 403 error.